**Double bookings at a dog grooming salon**

Two dogs keep landing in the same slot, and the salon's developer cannot tell whether the calendar tool is buggy or whether Claude Opus 5's script is misusing it. The tool was never tried alone.

The assistant uses programmatic tool calling, in which Claude calls tools from code in a code execution container (tool version `code_execution_20260120` or later). The recommended order is to test a tool independently before enabling programmatic calling for it. Running the calendar tool by itself with known inputs shows whether the fault lies there.

If the tool passes, two debugging habits narrow the rest. Check the `caller` field to confirm that a given call was programmatic. Log all tool calls and results to track the flow, so the sequence that led to the double booking can be read back step by step.